**LLM assertions and one-sentence rules**

LLM assertions, in the Claude Cookbook guide "Content policy enforcement with Claude", are model-judged fields that cover policy rules such as "no one who looks under 25". The judgment becomes a field value, and the model-free rule engine still decides the verdict. The guide also teaches adding a rule from one plain-English sentence. Its Python notebook imports `compile_single_rule` alongside the other pipeline functions:

```python
from pipeline import compile_policies, compile_single_rule, extract_fields
```